# Ruby and Rust side by side: two routes to `output_config.format`

JSON outputs are the part of Claude's structured outputs that sets the shape of Claude's reply, through the request field `output_config.format`. The Claude Ruby SDK and the Claude Rust SDK both let a type in the language serve as the schema. They differ in how the type is declared and where it is handed over. Both examples use Claude Opus 5.6.

**Ruby.** The class extends `Anthropic::BaseModel`, and the class itself becomes the format value in `messages.create`.

```ruby
client = Anthropic::Client.new

class RoomBooking < Anthropic::BaseModel
  required :guest, String
  required :projector_needed, Anthropic::Boolean
end

message = client.messages.create(
  model: Anthropic::Model::CLAUDE_OPUS_5_6,
  max_tokens: 1024,
  messages: [{ role: "user", content: "Extract the booking: Mia wants a room with a projector." }],
  output_config: { format: RoomBooking }
)
booking = message.parsed_output
```

From that class the SDK derives a JSON schema and transforms it. The parsed reply lands in `parsed_output` as a typed Ruby object.

**Rust.** The struct derives `Deserialize` from `serde` and `JsonSchema` from `schemars`. One command installs the crates and switches on the `schemars` feature of `anthropic` and the `derive` feature of `serde`:

```
cargo add anthropic schemars serde --features anthropic/schemars,serde/derive
```

```rust
use anthropic::{
    Client,
    types::messages::{MessageCreateParams, MessageParam, Model},
};
use schemars::JsonSchema;
use serde::Deserialize;

#[derive(Debug, Deserialize, JsonSchema)]
struct RoomBooking {
    guest: String,
    projector_needed: bool,
}

#[tokio::main]
async fn main() -> anthropic::Result<()> {
    let client = Client::from_env()?;
    let params = MessageCreateParams::builder()
        .model(Model::ClaudeOpus5_6)
        .max_tokens(1024)
        .messages([MessageParam::user("Extract the booking: Mia wants a room with a projector.")])
        .build();
    let response = client.messages().parse::<RoomBooking>(params).await?;
    println!("{:?}", response.parsed_output?);
    Ok(())
}
```

Here the request builder never mentions a format. The type is named in `parse()`, and the SDK transforms its schema and sends it as `output_config.format`. The deserialized value comes back in `parsed_output`, unwrapped with `?`.

**Shared rule.** In either language, each object in the schema should spell out all of its keys, as `guest` and `projector_needed` do above. A map, dictionary, or record type names no keys, which leaves Claude nothing listed to fill.